While writing the history store for a property-search agent, Olumide noticed that some reply blocks hold unreadable data. He added a filter that throws them away before sending search results back to Claude.

That filter should go. Extended thinking in the Claude API returns two kinds of reasoning block: `thinking` blocks, which carry a `signature`, and `redacted_thinking` blocks, whose content is not human readable. When tool results are passed back to Claude Sonnet 5.5, both kinds must stay in the conversation history, with signatures preserved. In the Python SDK, replaying the reply whole takes care of it:

```python
{"role": "assistant", "content": response.content}
```

Omitting thinking blocks raises no error, since the API accepts the request, but Claude Sonnet 5.5 then continues without the reasoning it did before the tool call. A block whose signature fails to verify is rejected with a 400.